A bookkeeper at a small architecture firm pays nearly every vendor by bank transfer and wants to set up the firm's new Claude subscription the same way. She has the routing and account numbers ready and is looking for the field to enter them.

The Claude Team plan has no such option. It accepts cards only: credit, debit, or prepaid. Other forms of payment, including ACH bank transfers, are not accepted at this time, so the firm's usual process won't work for this subscription.

Her practical route is to choose one of the firm's cards. A credit card is not required, because a debit card or a prepaid card is also an accepted payment method. An organization Owner can update the Team plan's payment method in Organization settings > Billing.